**Can I link my AWS account to whichever Anthropic organization is handy, try out user profiles, and undo it later?**

Don't count on undoing it. Once a cloud account or project is linked to the organization that holds your Claude user profiles, you cannot unlink it yourself. That is true of an AWS account used with Amazon Bedrock and of a Google Cloud project used with Claude Models on Google Cloud (Google managed). Decide carefully which organization should hold the profiles, and link only after that choice is settled.

One more step comes first for teams that offer their end customers zero data retention (ZDR). Those teams should plan how to separate traffic with their Anthropic account team before linking anything at all.